**Q: Which effort levels belong in a latency sweep on the Claude API? Everything from the default down?**

Two adjustments. First, restrict the sweep to levels that your Claude model accepts together with the `thinking` setting your code actually sends. Check the valid levels for that pairing before building the test matrix.

Second, go above the default as well as below it. Effort determines how many tokens the model spends on thinking, text and tool calls, and in an agent loop it usually shifts the number of calls too, so testing only downward leaves part of the range unmeasured. Run every accepted level on your eval, and remember that a higher level costs money: whatever it adds per task counts against your cost limit.